**Q: I just joined a marketing team and we have Anthropic's Marketing plugin installed. When would I actually reach for the brand review thing?**

The `brand-review` skill in the Marketing plugin (from the anthropics/knowledge-work-plugins repository) names three situations in its description. The first is checking a draft before it ships. The second is auditing copy for voice consistency and terminology, meaning whether the writing sounds like the same brand throughout and uses the brand's terms correctly. The third is screening for legal flags, such as unsubstantiated claims and missing disclaimers. So the skill suits a final pre-publication check, a broader audit of existing copy, or a pass aimed at risky claims.